Searches and fetches by Claude for Excel, PowerPoint, Word or Outlook are summarized in the trace sent to your OpenTelemetry collector. A `tool_search_tool_bm25` call yields a result count. A `web_search` call yields a result count plus `ok` or the API's error code. A `web_fetch` call yields the same kind of code, the host and a character count of the page data (of the base64 text, for a PDF). Fetch and tool search run only under a Claude account sign-in. All of this sits in the content attribute `tool.output` on `agent.tool_execution`, which the attribute size cap can truncate; `tool.output_chars` reports the untruncated length.